Getting an end customer back into a product after enrollment is the platform's job on Claude Platform. When the platform hands out an enrollment link for a user profile (the ID it sends on that customer's requests), it should also show a message such as "Return here once you have finished." The reminder is needed because Anthropic's Verification Portal leaves the customer on its own pages after they link the profile, and the platform hears nothing from Anthropic about the link having been made.